**Is the keyword list from `/seo-audit` in Anthropic's marketing plugin simply ordered by search volume?**

It is not. The keyword opportunity table is sorted by opportunity score, a rating of high, medium or low that combines search demand, difficulty and relevance to the user's business. Demand is therefore one input of three. The `/seo-audit` skill asks Claude for 15-25 keyword opportunities, laid out with these columns:

```
| Keyword | Est. Difficulty | Opportunity Score | Current Ranking | Intent | Recommended Content Type |
|---|---|---|---|---|---|
```

Each row thus pairs a keyword with its estimated difficulty, its score, where the site currently ranks, the search intent and a suggested type of content.